**Q: I assumed Draup for Sales just spits out a list of executive names for an account. Is there anything more to it?**

There is more than names. For identifying buyers, Draup's listing in the Claude marketplace says that Draup for Sales lists an account's key executives with their functions and their budget influence. It also reports recent executive arrivals and exits, so a seller can see who has lately joined or left the company. Finding the right decision makers is one of the typical uses that the listing gives for the plugin. The executive information comes from Draup's proprietary data, and what a user can retrieve follows that user's Draup subscription and permissions.